The Claude Console for Claude Models on Google Cloud (Anthropic managed) is entered by way of the Google Cloud console. Of the predefined IAM roles (`roles/claude.admin`, `roles/claude.user` and `roles/claude.viewer`), only `roles/claude.admin` opens it. For a task that is possible both in the Console and through the API or the `ant` CLI, the API or `ant` is the route to take. Most of the Admin API, however, is not offered on this platform.